# Design note: how the Beta stage of an MCP extension works

SEP-3392 (Extension Lifecycle, created 2026-09-25) places Beta between the Experimental prototype and the two settled outcomes for a Model Context Protocol (MCP) extension: Stable, which stays outside the core specification, and Core, which means promotion into it. A Beta extension is one that the Core Maintainers are willing to have implementers try. Real usage is the aim, so that implementers learn what needs to change and the design iterates.

**A reviewed entrance.** Beta begins with an Extensions Track SEP from an Extension Maintainer or the Working Group, reviewed like a Standards Track SEP. It names the Working Group and the Extension Maintainers and has a reference implementation in an official SDK. Acceptance moves the extension to `specification/beta/<name>`.

**Light process inside.** From then on, Extension Maintainers (those listed in the repository's `MAINTAINERS.md`) approve changes with no further Core Maintainer review. Several rules limit the churn. New optional fields, capability flags and other additive changes SHOULD be preferred. Breaking changes are allowed, but they SHOULD be rare, batched and announced in the Working Group or Interest Group channel ahead of the merge. The changelog rule is a MUST: every breaking change is listed with its introducing revision.

**A destination that can shift.** The Beta SEP SHOULD declare Stable or Core as the goal. Implementers should read that as a signal and not as a promise, since Extension Maintainers MAY revise it, announcing the revision like a breaking change. The SEP that takes the extension out of Beta has the final say.

**Evidence for the exit.** Extension Maintainers SHOULD keep a public list of known implementations and their feedback, which serves as the evidence for the next stage. Beta ends in Stable, Core or the archive.